**Signature and claim checks for a workload authorization grant**

A workload authorization grant is the JWT that a self-hosted Claude Managed Agents deployment trades for an access token. Among its required checks, the authorization server verifies these:

- The signature uses `RS256`, `ES256`, `ES384` or `ES512` under the key set trusted for `iss`.
- The `typ` header is `oauth-wag+jwt`.
- The `aud` claim holds the authorization server's issuer URL.
- The `exp` time hasn't passed.
- The `jti` value is new.